**Two Warp agents compared: PR review and social listening**

"How Warp builds self improving agents on Claude" is a webinar available on demand at claude.com. In it, Warp's founder and CEO, Zach Lloyd, and Anthropic's Applied AI team examine self-improvement loops for agents at a technical level. Its live demos include two agents that Warp runs in different lines of work.

| | PR review agent | Social listening bot |
|---|---|---|
| Area of work | Review of PRs | Community management |
| Role as described on the webinar page | Refines its own review criteria over time | Brings agentic workflows into community management |
| Appears in | Live demo and deep dive | Live demo and deep dive |

**The PR review agent.** The webinar page says that this agent's criteria are not fixed, because the agent itself refines them as time goes on. Walkthroughs aimed at developers show how it does this.

**The social listening bot.** Warp uses this bot for community management, as its way of introducing agentic workflows there.

**The shared topic.** Both demos appear in a session whose subject is the self-improvement loop. In the loops that the webinar presents, skills serve as the substrate that lets agents capture feedback from humans, review it and learn from it. The two agents are grouped in the webinar's learning outline under "Deep dives: PR review agent and social listening."